Deciding which hosts receive a Claude Tag Bundle credential (a secret held by a Bundle for an outside service) means sending a complete list, so every host that should remain has to be in it. Between 1 and 100 entries are accepted, written as a hostname such as `api.example.com` or as `*.` plus a domain, such as `*.example.com`. In the beta Update Bundle Credential endpoint of the Claude API, this list is `allowed_hosts`. A list that makes the credential match new requests has to be sent along with the secret.